Sending a Zoom chat message at the user level takes a `POST` request to the path below.

```
POST /v2/chat/users/me/messages
```

This endpoint belongs to the Zoom Team Chat API. It is listed under the heading "Team Chat API (user-level)" in `api-reference.md`, the reference file that ships with the team-chat skill of the Zoom plugin for Claude, which sits in the `partner-built` folder of Anthropic's knowledge-work-plugins GitHub repository.